`ant apply` creates the two resources in the OpenShell quickstart for Claude Managed Agents: the agent, `./agents/openshell-demo.md`, and the environment, `./environments/self-hosted.yaml`.

```sh
ant apply --dry-run .    # shows the plan
ant apply --yes .        # creates both, writes claude-lock.json
```

Healthy output lists both files as `created`, and a later run says `Everything is up to date`. The command must be run from the quickstart's own directory and never from the parent, because `ant apply` walks the directory it is given.